**Self-test: eval-driven cost reduction on the Claude API**

**1. A grid has 4 model tiers and 3 effort notches. How is it arranged, and how many cells does each search method run?**
Tiers go in rows by capability and effort notches in columns, low to high. A full grid runs 4 × 3 = 12 cells. A staircase walk, moving monotonically from the top-left cell, runs roughly 4 + 3 = 7, and the cells it omits are the expensive corner.

**2. The eval is inexpensive. Is the walk still worthwhile?**
Yes, though more for discipline than for dollars: its rules can be registered before the results arrive. A complete grid cost about $20 all-in in one measured program.

**3. Should a frontier tier above the default top row become a new row?**
By default it stays outside the grid as an extension that probes quality. Its price has repeatedly exceeded the top row's medium-effort cell, reaching about 7× the eventual winner in one measured migration. The cost-plausibility screen, a projection of the tier's low-effort cost, settles the question for each workload.

**4. An old config has a dated budget-tokens shape of thinking configuration. What happens on current Claude models?**
In a measured migration, every current model rejected that planted shape at the field level, as probes verified. No comparison could run until it was rewritten.

**5. Does a prompt audit always recover ten times what a model upgrade does?**
No. The multiple follows how dated the prompt is. One migration measured more than ten times the gap for a heavily dated, extended prompt and about 2× for lightly planted cruft.